**Q: My understanding is that the Finance Toolkit plugin for Claude only handles company fundamentals, such as ratios from the statements. I also need technical indicators and some macro data. Am I out of luck?**

No, the coverage is wider than fundamentals. The Finance Toolkit listing in the Claude marketplace does name 80+ fundamental ratios, but it also names 30+ technical indicators and 50+ macro and fixed income indicators, which match the two areas you need. The listing further includes 20+ risk and performance metrics, along with financial statements, historical prices and analyst estimates. These counts come from the plugin's listing, which gives them as part of its description of 200+ financial metrics for AI assistants.